Starting an `ant` CLI worker or an SDK worker on your own host makes a Claude Managed Agents deployment self-hosted, and that meets just one half of the retention exception. The beta product, offered on the Claude API and Claude Platform on AWS, is not eligible for zero data retention (ZDR), and self-hosting alone is not named as a way around that. The other half of the exception is Legacy ZDR.